Every request to adjust how Claude behaves in Slack lands on Daniel, the only Owner of his company's Claude organization. He would like his IT colleague Aisha to handle these requests, but he doesn't want to make her an Owner.

On the Enterprise plan, the **Claude Tag Admin** permission solves this. Claude Tag is Claude working in Slack, and the permission lets a member of the Claude organization administer it without the Owner role. It belongs to custom roles, managed at `claude.ai/admin-settings/roles`, and is listed under **Product controls** in the role editor. An Owner sets it up, so Daniel does the setup himself. Once Aisha's custom role includes the permission, she is a Claude Tag admin.

Some actions remain Owner-only, such as pairing or disconnecting workspaces. If Daniel wanted to hand off just one channel's setup, he would add a channel manager instead.